Objective, inventory, audience and conversion measurement are the factors by which one skill in the Display & Video 360 Skills - Automations.app plugin plans work in Google Display & Video 360 (DV360). What gets planned are campaigns, insertion orders and line items. The plugin's Claude marketplace listing gives this skill the name `dv360-campaign-planning`.